Async tools are an optional Claude API feature for slow custom tools. After Claude calls such a tool, the application returns a `tool_result` block for the call in the next user message, and that block can have `status: "running"`. The tool's output is then sent in later messages. This matters for parallel tool use, where every call in a turn gets a result in the next user message.